`jwt_kid_not_in_jwks` is a Workload Identity Federation failure reason that can appear when an Idira Secure Workload Access (SWA) workload exchanges its JWT-SVID, the short-lived token carrying its SPIFFE ID, for a Claude API access token. There are two things to examine, in order. First, check that the issuer attached to the federation rule has the SWA issuer URL and not the issuer URL of your Kubernetes cluster. Second, if the URL turns out to be right, look into key rotation and caching.